**Q: What do I need to rewrite in `managedMcpServers` entries for Claude Desktop?**

Claude Desktop v1.40609.0 (2026-08-27) deprecated several forms in third-party (3P) managed configuration, accepted until October 7, 2026, 12:00 PM Pacific Time:

- Replace the `scopes` list with `scope`.
- Remove `transport: "builtin"` and `source`.
- Replace `authorityHost` with `azureCloud: "us-gov-high"` for a GCC High tenant.
- Write `oauth` as `true` or an `oauth` object, not a number or string.
- Replace `oauth.scopes` or a list-valued `oauth.scope` with `oauth.scope` as one space-separated string.
- Add `transport: "http"`, `"sse"` or `"stdio"` to entries other than a built-in server. A built-in Microsoft 365 or GitHub entry takes no `transport`.

After the cut-off, an invalid entry makes that connector unavailable until you rewrite it.